**I'm new to MCP tasks. After I cancel one, do I keep polling until it shows `cancelled` before I clean up my bookkeeping?**

There's no need to wait. SEP-2663, the MCP Tasks Extension created 2026-04-27, lets a client delete everything it holds for a task as soon as it sends the `tasks/cancel` request. That includes, for example, the list of `inputRequests` keys it has already answered (`inputRequests` are the server-to-client requests a task surfaces when it needs input). Another `tasks/get` poll to watch for `cancelled` isn't required either. Dropping state is a MAY, so keeping it is also permitted. Avoid making cleanup depend on seeing `cancelled`, though, because cancellation is cooperative and the task may never reach that status.